`refusal` remains a possible `stop_reason` even when a Claude API request sets `fallbacks`, the beta parameter that re-runs a declined request on another model. On the final response of such a request, the value has a specific meaning: the whole fallback chain refused. TypeScript code that opts in to fallbacks should keep its refusal branch:

```typescript
if (response.stop_reason === "refusal" && response.stop_details) {
  console.log(`Whole chain refused: ${response.stop_details.explanation}`);
}
```